Server-side fallback and client-side fallback are the two ways to continue on another model after a Claude streaming refusal, where a safety classifier stopped the response. Server-side fallback retries inside the API, and client-side fallback retries in the SDK. Each one adds the second model's events to the stream that is already open. Claude Haiku 5.5 is a limited case: it lacks server-side fallback, and client-side fallback retries only some of its refusals in a stream.